**Avoiding a commit that worsens an outage**

During an outage, a developer may be about to commit changes to code connected with the incident in progress. A warning about that overlap is available: running `/risk-score` ahead of a commit to a production service triggers a check for active P1/P2 incidents on the service, and the developer is warned when the diff touches related code. The tool behind the warning is the PagerDuty Pre-Commit Risk Score plugin from PagerDuty.